A museum's exhibitions coordinator is preparing wall text for a touring show that will open abroad. She drafts the panels in Claude and wants them in other languages, but she would like a person to check the translated wording before it goes on a gallery wall. She wonders whether a translation service with human checking can be attached to the assistant she already uses.

The Claude marketplace lists a plugin that matches this need. It is called LILT, and its listing describes it as "High-quality translation with human verification." That description covers both things the coordinator cares about: the translation itself and a human check of it.

To get it, she opens the LILT listing at https://claude.com/marketplace/plugins/lilt and selects "Add to Claude." The link opens in a new tab.